**Leftover resources after a delete or rename**

Rename `agents/summarizer.md` and apply, and you end up with two agents: the new file name declares a new Claude API resource while the original stays. Deleting a file behaves similarly, since `ant apply` (`ant` CLI 1.30.0 or later) only warns and keeps the resource. Cleaning up those leftovers takes the `--prune` flag, which deletes skills and archives every other kind of resource.